**Q: We moved to Claude Opus 5 the week it came out, and my notes from then say Dreams didn't list it as supported. Is that still the case?**

A: Your notes predate the change. Claude Opus 5 (`claude-opus-5`) launched on July 24, 2026, and Dreams on Claude Platform added support for it on August 1, 2026, just over a week later. So Claude Opus 5 became a supported model for Dreams from that date. Keep the feature's status in mind when you plan around it: Dreams was a research preview when Claude Opus 5 support was added.